`anthropic.claude-haiku-5-5` is the Amazon Bedrock ID for Claude Haiku 5.5. The other latest models are `global.anthropic.claude-fable-5-2`, `global.anthropic.claude-opus-5-6` and `global.anthropic.claude-sonnet-5-6`. A listed Bedrock ID is the model's ID on the bedrock-mantle endpoint, except that a model served only on bedrock-runtime is shown by its inference profile ID. For Claude Sonnet 4.5 and later, Bedrock has global endpoints with dynamic routing and regional endpoints with guaranteed data routing. Lifecycle dates there are set by Bedrock.